Organizing the imports in a Java file, applying a quick fix, running a code action, or carrying out a source refactoring are all operations available to Claude Code when it is connected to the Eclipse JDT Language Server. The Claude marketplace groups these four under the refactoring capabilities of one plugin, `jdtls-lsp`, whose display name is Java LSP (Eclipse JDT.LS).